**Putting a space or an equals sign in a Claude Code telemetry attribute**

An organization name of two words can't go into a Claude Code custom telemetry attribute with a literal space, because whitespace is not an allowed character. Write `%20` where the space belongs. A value that needs `=` uses `%3D` in its place, and every other disallowed character is percent-encoded in the same way. The encoded text goes into the OpenTelemetry variable `OTEL_RESOURCE_ATTRIBUTES`, so the name "Example Organization" is set like this:

```bash
export OTEL_RESOURCE_ATTRIBUTES="org.name=Example%20Organization"
```